**The "Not executed" reply for computer calls**

The "Not executed" reply is what the tool runner in the Claude Python and TypeScript SDKs sends for computer calls it skips. Skipping happens in the beta computer toolset once a computer call fails: every later computer call in that same turn gets this answer in place of a result.

```
Not executed: an earlier computer action in this turn failed.
```

Your own loop has to reproduce the string exactly for the computer calls it skips. Don't reuse it for browser calls, whose skip text differs.